**Ending a connection that your database doesn't know about**

A podcast transcription tool is closing a studio's account. Its developer suspects that the studio connected again after the IDs in the database were saved, so the stored connection ID might miss the current link.

In Claude Platform OAuth Linked billing (beta), a connection ties the customer's Claude organization to their user profile. A revocation request to `https://auth.claude.com/v1/oauth/revoke` identifies its target in one of two ways. `connection_id` ends exactly one connection and is the normal choice when you hold the ID. `user_profile_id` replaces it and ends all of your app's connections on the profile, even one made after you saved your IDs.

The second option fits the studio. This JSON body includes the app's client authentication:

```json
{
  "user_profile_id": "uprof_01HV9Z",
  "client_id": "clid_01ABcDeFgHiJkLmNoPqRsTuV",
  "client_assertion_type": "urn:ietf:params:oauth:client-assertion-type:jwt-bearer",
  "client_assertion": "YOUR_CLIENT_ASSERTION_JWT"
}
```